The review-contract skill in Anthropic's Legal Productivity Plugin structures its clause-by-clause analysis as a five-step process. Claude first identifies the contract type, then determines the user's side. Third, it reads the entire contract before flagging any issues. Fourth, it analyzes each material clause against the position in the organization's playbook. Last, it considers the contract holistically, asking whether the overall risk allocation and commercial terms are balanced.